A recruiting platform uses an interview-scheduling agent on Claude Managed Agents. A coordinator calls on it, and so does the company's web app. After risk detection flagged the agent, the administrator turned off unneeded tools and dealt with every existing session. A teammate then points out that the web app is tied to one specific, earlier version of the agent.

Tying a caller to a specific version is called pinning, and it needs attention after a fix. Once a flagged Managed Agents agent has been changed, update any coordinators and clients that pin the agent's old version.

For this team, that means checking the coordinator and the web app client, and updating whichever of them pins the version from before the fix. The task belongs to the same cleanup step as updating or archiving existing sessions.